**Q: I want generation to halt the moment Claude writes a marker like "END_REPORT". How, and how do I know that's why it stopped?**

Pass the marker in `stop_sequences`, an optional array of custom strings in the Claude API's beta Messages API (`POST /v1/messages`). Encountering any one of them causes generation to stop:

```json
{"stop_sequences": ["END_REPORT", "###"]}
```

Two response fields tell you what happened. On a match, `stop_reason` is `"stop_sequence"`, and `stop_sequence` contains the string that matched, which is useful when you supply several. A turn that completes naturally has a `stop_reason` of `"end_turn"` instead. Mind the spelling: the request parameter is the plural `stop_sequences`, while the response field is the singular `stop_sequence`.